**Hunting through the Claude Console for where to make an API key and add a coworker to our Claude Platform on AWS org. Am I in the wrong place?**

For both tasks, yes. On Claude Platform on AWS, authentication and access are handled through AWS. Requests authenticate with AWS credentials or with API keys generated in the AWS Console, where the service page has an **API keys** entry. The Claude Console isn't where those keys come from. Organization membership is managed in AWS IAM, so adding a coworker is an IAM job.

Your code needs a matching change, because the Anthropic SDK has a separate client class for Claude Platform on AWS. It is `AnthropicAWS` in Python and `AnthropicAws` in TypeScript, and the client is in beta.